The ip-legal plugin's `cold-start-interview` skill, from Anthropic's claude-for-legal repository, closes Part 0 of its interview by writing to the plugin config. Two sections, `## Who's using this` and `## Available integrations`, are placed immediately after the `## Company profile` section. The skill also updates `## Outputs` so that the work-product header is conditional on the user's role, following the practice profile template.